**Our cleanup job archives or deletes Managed Agents sessions once they go idle. Sometimes it gets a 400, sometimes it works. What's going on?**

An open workflow run can explain that. In Claude Managed Agents (beta), a workflow run is the background execution of a program that coordinates many agents, and while one is open, an archive or delete of the session might be refused with 400 or might go through. The session's status doesn't settle it, so being `idle` isn't enough. On a refusal, `error.details.error_code` can be `"workflow_run_open"`.

Have the job end the runs first: ask the agent to stop them, or wait for each to finish. A paused run finishes on its own only when its lifetime passes. Once the runs have ended and the session is `idle`, send the archive or delete.